**Questions and answers: ZDR, HIPAA and preview status for MCP tunnels on Claude Platform**

*What is the feature in question?*
An MCP tunnel on Claude Platform links a workspace to Model Context Protocol (MCP) servers that run privately inside your network, so that Claude can call their tools.

*Can MCP tunnels be used under zero data retention?*
No. Zero data retention (ZDR) is one of two data handling statuses given for this feature, and tunnels are marked not eligible. The note attached to that status says that the feature is a research preview.

*And HIPAA?*
The answer is the same. MCP tunnels on Claude Platform are not HIPAA eligible.

*Which endpoint do these two statuses apply to?*
The applicable endpoint is `/v1/tunnels`. It qualifies for neither ZDR nor HIPAA.

*Is there a model on which tunnels have moved past research preview?*
There is none. The status is research preview on every model, so choosing Claude Opus 5.6 over Claude Sonnet 4.6, for instance, does not bring a more mature version of the feature.

*What does research preview mean in practice?*
Tunnels are provided "as-is", without any commitment on uptime, support or continuity. They rely on Cloudflare, a third-party network provider that makes no availability commitment for the underlying transport. Anthropic may change or discontinue them at any time.

*Where are the data flows explained?*
"Security model", part of the MCP tunnels on Claude Platform page, describes the data-flow boundary and gives the subprocessor details. Cloudflare is a subprocessor for the research preview. It cannot read MCP request or response payloads, but it does receive connection metadata: the egress IP address of the host running cloudflared (its tunnel connector), a cloudflared host fingerprint, connection timing and byte-volume, and the `*.tunnel.anthropic.com` subdomain assigned to your tunnel.